Prompt caching prices on Claude's pricing page reflect a 5-minute TTL. TTL stands for time to live, the length of time a cached entry lasts. The page states this as "Prompt caching pricing reflects 5-minute TTL" and follows it with a pointer to separate information about extended prompt caching.